**Which Claude Cowork plugin fits day-to-day engineering work?**

Software teams run standups, review code, make architecture decisions, respond to incidents and write technical documentation. In Claude Cowork, one plugin is built to streamline all five of those workflows, and its name is Engineering. A team can pair the Engineering plugin with its existing tools or use it standalone. Availability can depend on the admin when an admin manages plugins.